Passing only the end customer's ID as the override is a mistake in two SDK languages. On Amazon Bedrock `bedrock-runtime`, an earlier SDK version needs `user_profile_id` added manually, and in TypeScript and C# the option for doing so replaces everything in the body. An override holding just the ID would drop `model`, `max_tokens`, and `messages`. Repeat every field of the request next to `user_profile_id`. The options that behave this way are `body` in TypeScript and `MessageCreateParams.FromRawUnchecked()` in C#.